A JSON object whose `type` reads `"deployment_run"` is what the Claude API shows in its example of a deployment run. Besides `type`, it carries three identifiers (`id`, `deployment_id` and `session_id`), a `created_at` timestamp, and three nested objects named `agent`, `error` and `trigger_context`. This shape is the example 200 response of `POST /v1/deployments/{deployment_id}/run`, the beta Run Deployment Now endpoint.